**`ANTHROPIC_AUTH_TOKEN`, `CLAUDE_CODE_OAUTH_TOKEN`, `apiKeyHelper` and skill sync**

`ANTHROPIC_AUTH_TOKEN`, `CLAUDE_CODE_OAUTH_TOKEN` and `apiKeyHelper` each stop a Claude Code terminal session from syncing claude.ai skills when the `CLAUDE_CODE_SYNC_SKILLS` environment variable isn't set. A profile or federation credential has the same effect when it ranks above the user's login. Syncing refers to Claude Code downloading the skills enabled for the user's claude.ai account at session start.